The `/claude-api hillclimb` final report adds a failure taxonomy when the eval's zero scores have mixed causes. The taxonomy counts how many failures were refusals, how many were harness or serving errors (faults in the code running the eval or in serving the request), and how many were timeouts. These are set against genuine capability misses, where the Claude-powered app attempted the task and got it wrong. A single failure rate would hide that breakdown.